A timing side-channel that works only with network proximity and thousands of requests illustrates a particular kind of vulnerability. The impact is limited, the attacker must have either a login or network proximity, and on top of that, special conditions that the attacker doesn't control have to be in place. Claude Security, available in beta on Enterprise plans, gives such findings the Low severity.